**Q: I remember Sonnet 4.5 beating Sonnet 4 by a wider margin than it beat Opus in the Diode Computers test. Do I have that right, and what were the percentages?**

You have it right. A caption in Anthropic's December 12, 2025 article "Making Claude a better electrical engineer" gives the figures from blind head-to-head evaluations of circuit board reference designs. Diode Computers' electrical engineers preferred Claude Sonnet 4.5's designs over those from Sonnet 4 by 82% vs 18%, and over those from Opus 4 by 60% vs 40%. Note that the caption names the Opus model as Opus 4, while the article's body text lists Claude Opus 4.1 among the models evaluated.